**Prompt injection and computer use agents**

A computer use agent is a model that looks at a screen and clicks, types and navigates. Prompt injection is an attempt to hijack such an agent with adversarial instructions placed in the content it processes. In its May 2026 article on computer and browser use, written for the Claude 4.6 family (Opus 4.6, Sonnet 4.6, Haiku 4.5) and Claude Opus 4.7, Anthropic explains that these agents meet untrusted content by design. Any screenshot, webpage or application UI might carry hidden text, manipulated images, deceptive UI elements or social engineering. In a typical API integration the developer controls the inputs. Here the inputs are the open internet and whatever software the agent is navigating.

Anthropic warns that the risk grows as agents become more capable and more widely deployed. A manipulated agent can take real-world actions such as filling out forms, downloading files or navigating to malicious URLs, so Anthropic calls robust defenses essential for any production deployment.

Its own defense has three layers. The first is training-time robustness: through reinforcement learning, Claude is exposed to injected content in simulated web pages and application UIs and is rewarded for correctly identifying and refusing malicious instructions. The model thereby becomes the first line of defense. The second is real-time classifiers, probes that scan content entering the context window, flag potential attacks across modalities and adjust Claude's behavior when they identify one. The third is continuous red teaming, in which Anthropic's security researchers probe the defenses and Anthropic joins external adversarial evaluations. Anthropic said it had kept investing in all three since its initial computer use research preview, and that each new model generation gets stronger training-time defenses and more capable classifiers.